Several long agent runs are still in progress on a data visualization environment (a reusable container template), and the next batch of sessions should not start there. Claude Managed Agents (beta) has one call that blocks new sessions from referencing the environment and lets the running ones continue. Its cost is permanence: once it is applied, the environment stays read-only and no operation restores it. The call is archive, sent as `POST /v1/environments/{id}/archive`.